Python accounted for 14% of queries and HTML/CSS for 28%, while the largest share, 31%, went to JavaScript/TypeScript. These language figures appear in Kashyap Coimbatore Murali's guide to measuring the return on a Claude Code investment. He credits them to Anthropic's research on software development impact, which the guide links at https://www.anthropic.com/research/impact-software-development.